An identifier beginning with `slch_` marks a Slack channel set up for Claude Tag, unlike Slack's own channel identifiers, which begin with `C` or `G`. The Anthropic Terraform provider (public beta) uses the `slch_` form when it describes the channel as the settings level behind `enabled` or `environment_id`. The read-only field is `slack_channel_id`, nested in the `slack_channel` level under `sources.enabled` and `sources.environment_id` of the `anthropic_beta_claude_tag_slack_channel` data source.

```text
slack_channel.slack_channel_id  (String)  starts with slch_
```